A technical writer named Tomasz is preparing an internal briefing on where MCP's connection layer is heading. So far he has pieced it together from scattered chat messages and wants a dependable place to look.

He should read the modelcontextprotocol/transports-wg repository on GitHub, where the MCP Transports Working Group maintains its current technical focus, its proposal strategy and supporting detail. The group's output comes in four forms: transport proposals, SEPs (the form in which it presents an agreed solution to MCP's Core Maintainers), implementation evidence and guidance.

One caution applies to his briefing. The repository has its own mission statement, and it gives useful context, but it cannot expand the boundaries set in the group's charter. If the repository text seems to suggest a wider remit, Tomasz should describe the group's scope as the charter defines it.